Who made this call, and at what time? An incident timeline tool at a boat-rental marketplace has empty "person" and "time" cells for security sign-offs, and staff fill them in by asking around.

The answer is already inside the Security posture activity that the Claude Platform Compliance API Activity Feed returns. Here is part of one whose `action` is `attested`, meaning that a person recorded a statement (an attestation) about a security control that had none:

```json
{
  "created_at": "2026-10-20T15:04:00.220114Z",
  "actor": {
    "type": "user_actor",
    "email_address": "priya@example.com",
    "user_id": "user_01WxYzAbCdEfGhJkMnPqRsTu",
    "ip_address": "192.0.2.34",
    "user_agent": "Mozilla/5.0..."
  },
  "action": "attested"
}
```

In this activity, `actor` has the type `user_actor` and points to the person who attested through `user_id` and `email_address`. It also includes an `ip_address` and a `user_agent`. The "person" cell can take the email address, and the "time" cell can take `created_at`, which here marks when the person attested.